**Troubleshooting: Claude Code sign-in to an organization managed in the Enterprise Admin Console**

These entries cover Claude Code in the terminal and in VS Code.

**Message: `You chose an organization that is managed in Anthropic's Enterprise Admin Console`**
Cause: the switch **Allow sign-in from Claude Code in terminals and IDEs** is still off, which is its default. Claude Code discards the sign-in. Fix: an admin turns on sign-in. Claude Desktop isn't affected by this switch.

**Message: `Signed in to the organization`, together with `The organization's settings won't apply on this computer, because the computer's own managed settings take priority.`**
Cause: the removal of Claude Code managed settings is incomplete. A single leftover setting is enough for the computer to keep ignoring the console. Fix: finish the removal, checking `managed-settings.json`, drop-in files, the MDM profile, and the registry policy. In this state the developer's own Claude login or API key can also stop working. It recovers when the removal is finished, or when the developer runs:

```bash
claude auth logout
```

**Symptom: Claude Code refuses to start for developers who were signed in**
Cause: an admin may have turned the sign-in switch off again, and Claude Code displays the reason. Sessions that were already open behave differently: they can go on using the organization's connection and their current settings until the developer exits. To cut off such a session's model requests earlier, remove that developer's access to the provider or gateway.

**Symptom: developers still need their own Google Cloud or Azure credentials with in-app Workforce Identity or Entra ID sign-in**
Cause: the sign-in flow is `broker` and only the first switch was turned on. Fix, for browser sign-in on Claude Code 2.1.345 or later: follow the first two steps of "Allow browser sign-in where your gateway uses the Entra broker", then its last step.